Supervision style is what the legal-clinic cold-start-interview skill calls the key decision of its interview. The skill, which is the supervising professor's one-time law school clinic setup in Anthropic's claude-for-legal repository, offers three options for it. The professor can choose a formal review queue, configurable flags, or lighter-touch supervision as the way the clinic is supervised.